Resources, vault IDs and the conversation are the three things attached to a Claude Managed Agents session. Resources means files, repos and memory stores, and they are attached at startup. Vault IDs are references to MCP credentials. The conversation is the event stream, covering events going into the session and events coming out of it. These belong to the session at `/v1/sessions`, whereas the model, system prompt, tools, MCP servers and skills are defined on the agent.